**Worked example: four tickets from a Claude Desktop bootstrap pilot**

An IT team pilots Claude Desktop with a bootstrap server at `https://config.example.com/bootstrap`, which returns each user's configuration as JSON. Sign-in uses device-code mode.

**Ticket 1: "The browser opened our identity provider's device page."** The team had used the provider's address as `verification_uri`. Device-code mode requires that URI to share the origin of `bootstrapUrl`, here `https://config.example.com`. They host their own page on that origin and federate behind it.

**Ticket 2: "I signed in, and the app asked me again."** An immediate re-prompt after a successful browser sign-in suggests a `401` or `403` from the server. The server's log shows `403`, so the user is authenticated but missing from the entitled group or role, and the team adds her. A `401` would have sent them to the token's `aud` (audience) claim, because the requested scope must produce a token whose audience the server validates.

**Ticket 3: "None of the company settings are there."** The user has an **Apply settings from your organization?** dialog open. While it waits for his consent, the whole response is pending and nothing from it has been applied.

**Ticket 4: "One setting never arrived."** Partial application has three likely causes: failed schema validation, structural exclusion, or origin pinning. The desktop log says which keys were dropped and why. This user is on Windows, so the team opens `%LOCALAPPDATA%\Claude-3p\logs\main.log` and finds a schema validation failure. The same file is `~/Library/Logs/Claude-3p/main.log` on macOS and `~/.config/Claude-3p/logs/main.log` on Linux.